Same model, same tool, yet the follow-up request gets a prompt cache miss: on the Claude Messages API, check whether the Agent Skills list grew. A spreadsheet request followed by a slides request shows the effect, using these Python values:

```python
tools = [{"type": "code_execution_20250825", "name": "code_execution"}]

first_container = {
    "skills": [{"type": "anthropic", "skill_id": "xlsx", "version": "latest"}]
}

second_container = {
    "skills": [
        {"type": "anthropic", "skill_id": "xlsx", "version": "latest"},
        {"type": "anthropic", "skill_id": "pptx", "version": "latest"},
    ]
}
```

Skills are rendered into the system prompt, so the extra `pptx` entry in the second `container` value alters the prefix that prompt caching matches on.